**Could someone paste a real message thread error body? I'm writing the parser.**

This one comes from the Claude API's beta message threads feature:

```json
{
  "type": "error",
  "error": {
    "type": "invalid_request_error",
    "message": "thread: a maximum of 4 blocks with cache_control may be provided when `thread` is set. Found 5.",
    "details": {
      "error_code": "thread_unsupported_request",
      "unsupported": ["cache_control"]
    }
  },
  "request_id": "req_011CSHoEeqs5C35K2UUqR7Fy"
}
```

The thread code sits at `error.details.error_code`. Treat that field as optional in your parser, since some requests with `thread` fail with a 400 error that has no `error_code`. Two examples are a continue request that is missing `previous_message_id` and a continue request that includes `system` or `tools`.